While setting up models for a design agency in Lisbon, Duarte notices that one choice carries the word "global" in parentheses. He wants the agency's requests handled within Europe and wonders what the mark means.

In Claude Desktop on third-party (3P) with Amazon Bedrock outside the US, a model marked **(global)** has a `global.` ID, so AWS can process its requests in any Region. To keep requests in a specific geography, the administrator enters an ID with that geography's prefix, such as `eu.`. Duarte skips the **(global)** choice and types the prefixed ID into `inferenceModels`, the key that lists the models the picker offers:

```json
{
  "inferenceModels": ["eu.anthropic.claude-sonnet-5"]
}
```

An agency in another geography would use that geography's prefix in the same way.